**Is the Manager 11 talk at Code with Claude purely technical, or does it get into design too?**

It covers both. The Code with Claude session on Manager 11, a football management game, is described as "the honest story of how one founder used AI to build a complex, living game from vision to shipped product." That founder is Rye Smith of Spruik Co. The session description names three topics: the UI/UX (user interface and user experience) decisions, the technical engine underneath the game, and what building with Claude actually feels like day to day. Design choices therefore appear alongside the engine work and Smith's daily experience of working with Claude.